`getSubSessionHelper()`, `getBroadcastStreamingController()` and `getLiveTranscriptionHelper()` are accessors on the root SDK object in the Zoom Video SDK for Windows. The first leads to joining a subsession by its ID, the second to starting a broadcast, and the third to starting live transcription. The partner-built Zoom plugin's guide gives one navigation path for each.

```cpp
sdk->getSubSessionHelper()->joinSubSession(id)
sdk->getBroadcastStreamingController()->startBroadcast()
sdk->getLiveTranscriptionHelper()->startLiveTranscription()
```